"Cost Optimization on the Claude API" is a Claude Cookbook guide published on August 9, 2026. It is eval-driven, and it shows how to run agents on frontier models at production cost by applying the Claude API's cost levers one at a time. Its content is the checklist that Anthropic's Applied AI team runs builders through to bring API spend into line without sacrificing product quality.